**`id` and `fingerprint` on `anthropic_beta_tunnel_certificate`**

`id` and `fingerprint` are among the read-only String attributes of `anthropic_beta_tunnel_certificate`, the Anthropic Terraform provider's resource for a CA certificate attached to a tunnel. The `id` attribute is the certificate's unique identifier and carries the prefix `tcrt_`. The `fingerprint` attribute is the SHA-256 fingerprint of the certificate's DER encoding, written in lowercase hex.